**`add_mcp_server()`, `remove_mcp_server()` and `McpServerStatus`**

`add_mcp_server()` and `remove_mcp_server()` are MCP control methods that version 0.1.46 of the Claude Agent SDK for Python introduced for managing MCP (Model Context Protocol) servers at runtime. `McpServerStatus` was added alongside them in the same version as a typed representation of an MCP server's status.